**A turn span that outlives its parent**

*In our Claude Managed Agents trace, an `anthropic.session.turn` bar keeps going after the span above it has closed. Is our OpenTelemetry export broken?*

Your export is fine. OpenTelemetry tracing gives a Managed Agents session one span per Sessions API request and one `anthropic.session.turn` span per agent turn. When a request starts a turn, the turn span becomes a child of that request's span. For example, an `anthropic.sessions.events.send` request that delivers a user message has a server span from the API, and the turn sits under it. The turn can continue after that server span has finished, so a child bar that extends past its parent is expected here.